A new matter can reach in-house counsel in several ways, and the intake is sharper when the initiating complaint, demand or subpoena is available. For that reason the user is invited to attach the document or give its path, and the route of arrival is logged as `demand-letter`, `complaint-served`, `subpoena`, `regulator-inquiry`, `internal-report` or `pre-suit-threat`. Both happen in the Source step, the third step of the litigation-legal plugin's `/matter-intake` skill in the anthropics/claude-for-legal repository.